**We run Claude Opus 4.6 on Google Cloud and Claude Platform on AWS. Can it skip thinking on both? What else can?**

Yes on both. One Messages API model list covers the Claude API, Amazon Bedrock (bedrock-runtime), Claude Platform on AWS, Claude Models on Google Cloud (Anthropic managed and Google managed) and Microsoft Foundry (hosted on Anthropic).

Thinking can be turned off there on Claude Opus 4.8, Opus 4.7, Opus 4.6, Opus 4.5, Sonnet 5, Sonnet 4.6 and Haiku 4.5.

Three more models allow it only at `high` effort or lower. Claude Opus 5 and Claude Haiku 5.5 take a `thinking.type` of `disabled`, and Claude Sonnet 5.5 takes `between_tools`.